`client.Beta.Messages.Batches` and `client.Messages.Batches` are separate entry points in the Claude Go SDK for Message Batches, the asynchronous way to run Messages API requests. The first is the one to pick when the batch depends on a beta feature. It comes with its own types: each batch type has a twin with `Beta` in front, such as `BetaMessageBatchNewParams` for `MessageBatchNewParams` and `BetaMessageBatchGetParams` for `MessageBatchGetParams`.

```go
// standard
client.Messages.Batches.Get(ctx, batchID, anthropic.MessageBatchGetParams{})
// beta
client.Beta.Messages.Batches.Get(ctx, batchID, anthropic.BetaMessageBatchGetParams{})
```